Ingrid, a data analyst at a security training company, exports all customers at once and reports that nobody holds any access level, because that part of every record is empty.

Her export used the list of user profiles in the Claude API's beta user profiles feature. In a `BetaUserProfile`, `programs.cyber.tiers` holds the Cyber Verification Program tiers, and a response reports either every tier or none. The list reports none: `tiers` is `{}`, which does not mean that the tiers are inactive.

Retrieving a single profile normally does report them. Every tier (`a`, `b` and `c`) then has a key, whether or not it applies to that profile. Ingrid should retrieve each profile, read each tier's `status`, and count any `{}` as not reported. `programs` is absent under the `user-profiles-2026-09-04` and earlier beta headers.